**Q: We run Claude Desktop against our own cloud provider. Do Anthropic's terms still cover the app itself?**

Yes. Use of the Claude Desktop application is subject to Anthropic's Commercial Terms of Service (anthropic.com/legal/commercial-terms), and that includes Claude Desktop on third-party (3P) mode, where model inference goes through a provider you configure instead of the default route. The license for the desktop software and the agreement for inference are two separate matters. Pointing the app at Amazon Bedrock or Google Cloud's Agent Platform changes who bills you for inference and whose agreement covers that usage, but the application you install on employee devices stays under Anthropic's Commercial Terms.